Kwame's platform team keeps logs in one system and metrics in another. In Claude Code's managed settings he set a separate destination for each, yet everything from the desktop app still arrives at a single collector.

That is how Claude Desktop on third-party (3P) behaves once `otlpEndpoint` is set: all signals go to that one address. Sessions in the Claude tab and the Code tab ignore these per-signal endpoint variables in Claude Code's own settings on the device, managed settings included:

- `OTEL_EXPORTER_OTLP_LOGS_ENDPOINT`
- `OTEL_EXPORTER_OTLP_METRICS_ENDPOINT`
- `OTEL_EXPORTER_OTLP_TRACES_ENDPOINT`

Editing those variables won't change where the desktop sessions send data. Kwame should leave `otlpEndpoint` pointing at his OpenTelemetry collector and do the split there, routing logs to one system and metrics to the other from inside the collector.